A game studio uses an agent to generate level scripts, and its C# build step reports success whenever the loop reading agent updates finishes. Now and then the step passes with only half the work delivered and no error in the log.

The event stream of a Claude Managed Agents session (beta) can end before the turn does, so finishing enumeration doesn't prove completion. Track a `done` flag that only a final idle or a terminated event sets. If the loop exits with the flag still false, treat it as needing a reconnect, for example by throwing an `IOException`.

```csharp
bool done = false;
await foreach (var e in stream.Enumerate())
{
    if (e.Value is BetaManagedAgentsSessionStatusIdleEvent idle)
        done = idle.StopReason.Value is not BetaManagedAgentsSessionRequiresAction;
    else if (e.Value is BetaManagedAgentsSessionStatusTerminatedEvent)
        done = true;
    if (done) break;
}
if (!done) throw new IOException("The stream ended before the turn did; reconnect.");
```

To recover, open a new stream with `WithRawResponse.StreamStreaming(session.ID)`, and don't send the user message again.